`block.type == "text"` is the check that lets this Python SDK example print only the text blocks of a Claude Sonnet 5.6 response. The Messages API request has no `thinking` field, which the model's rules allow, and it sets effort to `"medium"`. The code also reads `response.stop_reason`.

```python
client = anthropic.Anthropic()

response = client.messages.create(
    model="claude-sonnet-5-6",
    max_tokens=4096,
    messages=[{"role": "user", "content": "Compare SQL and NoSQL databases"}],
    output_config={"effort": "medium"},
)

print(f"Stop reason: {response.stop_reason}")
for block in response.content:
    if block.type == "text":
        print(block.text)
```